App store reviews, NPS/CSAT responses and support tickets or feedback can all serve as input for a research synthesis, alongside material from formal studies. That study material can be recordings or notes from usability tests, transcripts or notes from interviews, or survey results supplied in a CSV or pasted in directly. Every one of these appears on the accepted-input list of `/research-synthesis`, a skill in the Design plugin that Anthropic publishes in anthropics/knowledge-work-plugins.